**Platform clients in the Anthropic TypeScript SDK: state and unserved resources**

A platform client in the Anthropic TypeScript SDK is one of the clients in `packages/{aws,bedrock,foundry,google-cloud,vertex}-sdk` of anthropics/anthropic-sdk-typescript. It keeps its own state in private fields, and it carries that state into copies through its `withOptions` override. Where the platform doesn't serve a resource, the client exposes that resource as a getter that throws.